During a handoff call, a network technician hears "have a look at 4821" and wants to pull that outage's full record through PagerDuty's API. His first instinct is to put the number straight into the URL.

That number is the wrong identifier if it is the incident's `incident_number`. According to the endpoint reference in the `pagerduty-api` skill of Anthropic's `claude-tag-plugins` repository, the call that returns one incident is:

```
GET /incidents/{id}
```

Here `{id}` is the incident's alphanumeric ID, which has the form `Q...`. It is not the `incident_number`. The technician therefore needs the `Q...` value for the outage before making the call, and he puts that value in the path in place of `{id}`.